**Hooks in the Cognee Memory plugin**

Cognee Memory, a knowledge graph memory plugin for Claude Code, uses eight hooks, which are actions tied to events in a session. `SessionStart` and `SessionEnd` run when a session starts and ends. `UserPromptSubmit` runs when a prompt is submitted. `PreToolUse` and `PostToolUse` run before and after a tool call. `PreCompact` runs before a conversation is compacted, and `Stop` runs when Claude finishes responding. The eighth hook is `StopFailure`.